**`organizationPluginsUrl` and other settings past their deprecation date in Claude Desktop**

`organizationPluginsUrl` is an example of a Claude Desktop setting past its deprecation date. From v4.16336.0 (2026-11-03), the app ignored such settings rather than reporting a configuration error. A device profile holding only settings of this kind therefore has no effect, whereas it used to lock local settings and set aside a served configuration. There is a deletion risk: if the Enterprise Admin Console delivers that device's configuration, the configuration applies again, and its retention periods then delete idle sessions for good.